A travel-planning assistant calls the company's own hotel lookup function and also needs to search the web for local events. The founder's spreadsheet has a blank row labeled "fee per function call".

Tool use on the Claude API is priced from up to three parts: the total input tokens sent to the model, including those in the `tools` parameter; the output tokens generated; and, for server-side tools, additional usage-based charges.

The hotel lookup is a client-side tool, run by the company's own code, so requests that use it are priced like any other Claude API request. Its spreadsheet row needs only token costs. Web search is a server-side tool that charges per search performed: $10 USD per 1,000 searches on the Claude API, plus standard token costs for the search-generated content. The founder should budget one line for tokens and a second for searches.